`id` is a deprecated string field in the response of the Claude API's Compliance API endpoint Delete file (`DELETE /v1/compliance/apps/chats/files/{claude_file_id}`). Its replacement is `claude_file_id`, which holds the ID of the deleted file. Since `id` always has the same value as `claude_file_id`, switching a client from the old field to the new one loses no information.